An engineering manager at a nonprofit has a planning meeting tomorrow. A teammate has offered to run a Claude planning command about letting AI work with the organization's Zoom data, and the manager wants to know what she will get back so she can set the agenda.

The command is `/setup-zoom-mcp`, a skill from the partner-built Zoom plugin in Anthropic's knowledge-work-plugins repository that decides when Zoom MCP fits and produces a setup plan. Its output has five parts:

- a recommended MCP strategy
- connector expectations
- hybrid boundaries, if REST is also required
- risks and setup notes
- relevant skill links

The hybrid boundaries are conditional: they belong in the output when the plan needs Zoom's REST API alongside MCP. The manager can give each of the five parts its own agenda item.